Priya builds mobile features and opens several GitHub pull requests a day. Each one pulls her back later: a reviewer asks for a tweak, a check turns red, or the main branch moves and her branch no longer merges cleanly. She wants something to handle that follow-up while she starts the next ticket.

PR Steward fits this. It is an agent that works on the GitHub pull requests that you open, in repositories where it's turned on. It pushes commits to address review feedback, and it attempts to fix failing checks and resolve merge conflicts. Those fixes are attempts, so a check or a conflict can still need Priya's attention. If it's on in her team's repository, it marks the pull requests it watches with the `claude-pr-steward-watching` label.